When a Claude application fails an eval, meaning an empirical test of one of its success criteria, rewriting the prompt is not always the best fix. Some criteria respond to changes in the prompt, while others are better solved by different means. The criteria that are controllable through the prompt are the ones suited to prompt engineering.